# FAQ: Thinking and Assistant Turns After a Claude Model Upgrade

**My Claude API requests use extended thinking. What replaces it?**
Adaptive thinking is the mode to move to on Claude 4.6 and later models. How deeply the model thinks is then controlled with effort.

**Can I leave my token budget in the request for now?**
Not if the target is Claude 4.7 or later. Those models answer a request containing `budget_tokens`, the extended thinking parameter, with a 400 error.

**I searched my C# project for `budget_tokens` and found nothing. Am I safe?**
Search again with the SDK's spelling. The C# and Go SDKs call the parameter `BudgetTokens`, while the Java and PHP SDKs call it `budgetTokens`. Claude 4.7 and later models return the same 400 error whichever spelling your language uses.

**I write the first words of Claude's reply myself to steer it. Does that carry over?**
That technique is a prefilled response: text you supply on the last assistant turn. Support for it ends starting with Claude 4.6 models and Claude Mythos Preview, so any prompt that depends on it has to move to an alternative.

**What should I do with the assistant turns that Claude generates?**
Store each one exactly as the Claude API returned it and append it to the conversation in that form. Thinking blocks, the parts of a response that hold the model's thinking, go back unchanged along with the rest of the turn.

**May I tidy the stored history before the next request?**
When migrating to current Claude models, keep the history append-only: new turns go on the end, and existing turns stay as they are.